The MCP Apps Working Group maintains the official extension for interactive user interfaces over the Model Context Protocol (MCP), and it tracks its live work on GitHub. The two places it uses are the issue tracker and the pull requests of the modelcontextprotocol/ext-apps repository. The group's charter names only the headline workstreams, while the live work itself appears in those issues and pull requests.